A developer calling the Messages API on the Claude API who wants to set a thinking token budget, on a model where that setting is marked available rather than deprecated, has three choices. They are Claude Haiku 4.5, Claude Opus 4.5 and Claude Mythos Preview. The budget goes in `budget_tokens` with the thinking type set to `"enabled"`, a combination known as extended thinking.